**A clock read, a rebuilt first message, a growing tool list**

Three habits make the front of a Claude API request differ from one call to the next: a prompt builder inserts the time or an environment value, the first message is regenerated from current state, or `tools` is changed after the session begins. On Claude Fable 5.2 and other preserved thinking models, such a change invalidates later reasoning blocks. The Python script `prefix_diff.py`, run with `--scan`, points to lines resembling these habits, though nothing it flags is established until a request diff or an API response backs it.